# How to list and inspect Amazon S3 storage buckets with the Admin API (Python)

This procedure applies to Amazon S3 buckets registered as customer-owned storage for Enterprise Frontier Safeguards (EFS), which is in beta. The requests are Admin API requests and use the credentials from customer-owned storage setup.

**Step 1: List your buckets.** Call `GET /v1/organizations/external_storage`. The newest buckets come first, and a page holds 20 results. Passing `?limit=` raises the page size to as many as 1,000. When you need the following page, take the `next_page` value from the response and send it as `?page=`.

**Step 2: Retrieve one bucket.** With the Python SDK, pass the storage ID to `retrieve` and read `status.type`:

```python
import anthropic

client = anthropic.Anthropic()

storage = client.beta.organization.external_storage.retrieve(
    "estrg_01SDCCSbTxrXDpWc1phhtcfK"
)

print(f"status: {storage.status.type}")
```

**Step 3: Interpret the value.** `status.type` gives the bucket's place in its lifecycle, and each value corresponds to a label in the Claude Console:

- `pending_configuration` is **Needs setup**: the bucket is registered but has not been activated.
- `available` is **Ready**: the bucket is activated and no workspace uses it.
- `active` is **Active**: one or more workspaces are set to use it.
- `draining` is **Draining**: no workspace uses it today, though at least one did earlier.

**Step 4: Read the health fields.** When the type is `available`, `active`, or `draining`, the `status` object has two more fields. `healthy` reports whether the bucket passed its latest check, and `last_checked_at` gives the time that check ran. An `available` or `active` bucket with `healthy` set to `false` is labeled **Failed last check** in the Claude Console.